**Q: RingCentral Phone for Claude is lookup only, right? It can't send texts?**

That's mistaken. Much of what RingCentral Phone does is retrieval, such as finding missed calls, SMS conversations and voicemails in your RingCentral account, but its Claude marketplace listing adds that when you are ready to follow up, it can also help send SMS messages through RingCentral. The plugin's tool list includes a tool named `message_store_create_smsmessage`. A user could, for example, ask "Find my texts with Alex," read the conversation, and then have RingCentral Phone help send an SMS reply. The plugin is a beta designed for individual users handling their personal communications.